Claude Academy enrollment endpoints are part of the Claude Admin API and carry two availability conditions. The organization must be a Claude Enterprise (claude.ai) organization, because Claude Console (Claude Platform) organizations do not get these endpoints. It must also not have HIPAA readiness enabled, since Enterprise organizations with that setting turned on are the exception to availability.